`claude://code/new` opens the new-session composer, the place where a Claude Code session is started, in the Code tab of the Claude mobile app for iOS or Android. The composer can be prefilled through four parameters: `q` for the text, `mode` for the session mode, `repo` for a GitHub repository and `branch` for a branch. All four are optional, so the bare link is valid. It requires Claude Code access on the account.

```
claude://code/new
```